Graceful stops and kills affect memory differently on a self-hosted Claude Managed Agents worker (beta). Stopping the worker gracefully mid-session, or stopping the session's work item, uploads new and changed memory files and removes the store directories. No deletions are sent, so a memory the agent deleted remains in the store unless an earlier sync had already removed it. A killed worker performs no teardown at all: unsynced edits are lost, and the store directories remain on disk.